`/plugin marketplace list` shows the marketplaces you have in Claude Code, meaning the catalogs that plugins are installed from. It is useful when you don't know which marketplace lists a plugin you want. Run it in a session, then open `/plugin` and browse the **Discover** tab for the plugin's name.

```text
/plugin marketplace list
```